Keep-tail compaction, background compaction and on-demand compaction are three forms of Claude's compaction feature, which has beta status on Amazon Bedrock overall. Anthropic's docs list neither Claude Fable 5.2 nor Claude Mythos 5.2 on Bedrock for any of the three. The platform's beta status is therefore no basis for assuming they work with these models, and a Bedrock integration built on Fable 5.2 or Mythos 5.2 should not depend on them.